**Taking item 4 first in the support-desk as-tool run**

Only one change was made in the as-tool example session of 2026-10-09 in Anthropic's single-agent-loop-kit support-desk example, and the person chose it themselves rather than following the default order. They skipped the first three worklist items, which remained unstarted, and went to the fourth: calling `diagnostics` as a tool. Because variant numbers follow the order in which changes are actually made, the following change was to be `v2`, and this one ran against `baseline` as `v1`.